**Q: I've clicked through half the AWS Console hunting for an Enterprise Frontier Safeguards settings panel. Am I looking in the wrong place?**

You're one step short. On Claude Platform on AWS, the AWS Console is the entry point, but Enterprise Frontier Safeguards (EFS) is set up in the Claude Console, which you open from the AWS Console. From there the work falls into three parts:

1. Add your cloud resources, meaning storage buckets and encryption keys.
2. Turn on EFS for a workspace.
3. Check the setup.

EFS is in beta, and some choices along the way can't be undone, so plan the setup before you begin the first part.